**Design note: what an error log for the Compliance API should store**

An integration with the Claude Compliance API benefits from one record per failed call. The fields follow from the standard Claude API error format, which the Compliance API uses: the status code is outside the 2xx range, the response has a `request-id` header, and the JSON body holds an `error` object with `type` and `message`.

A key without the needed scope, for instance, produces this body:

```json
{
  "error": {
    "type": "permission_error",
    "message": "Missing required scopes. Got: ['read:compliance_activities'] Needed one of: ['read:compliance_user_data', 'read:org_audit']"
  }
}
```

| Field to store | Purpose |
| --- | --- |
| HTTP status | Branching in code |
| `error.type` | Branching in code |
| `error.details.error_code`, when present | Separating responses with the same status and type |
| `error.message` | Reading by operators, and last-resort matching |
| `request-id` header | Escalation to support |

Status and type drive the logic because both belong to the API contract. Message text has a weaker guarantee: it is steady enough to paste into a runbook, yet its wording might change over time.

The message still earns its place in the log for two reasons. It carries detail that a person can act on. In the body above, it shows the scope that the key holds after `Got:` and the scopes that would satisfy the request after `Needed one of:`. It is also the only distinguishing mark for some errors. A few responses share both status and type, and when such a response has no `error.details.error_code`, the message is what tells it apart.

The `request-id` value is a header, so a logger that saves only the body loses it. Support escalations should include it.